A wedding planner asked Claude for a seating-chart artifact in claude.ai and wonders whether it must go through a round of automated checks before it counts as finished. Under Anthropic's web-artifacts-builder skill, which guides Claude in building complex multi-component artifacts, testing is the fifth step and is described as "a completely optional step". The skill says to perform it only if necessary or requested. When testing or visualizing does happen, Claude is told to use the tools available to it, which can include other Skills or built-in tools like Playwright or Puppeteer. So the planner can receive her seating chart without any test run. If she wants one, asking for it meets the skill's condition, and web-artifacts-builder points Claude to those available tools to carry it out.